**How many tools does the QuickStart plugin give Claude, and what do they cover?**

The Claude marketplace listing for QuickStart, an accounting plugin, shows 24 tools. Going by their names, they fall into these groups:

- Records: ten tools, such as `create_record` and `read_record`.
- Reports: five tools, such as `report_catalog` and `run_report`.
- Preferences: three tools, such as `set_preferences`.
- Attachments and files: three tools, such as `set_record_attachment`.
- Notifications: one tool, `notifications`.
- A to-do list: one tool, `todo_list`.
- Support requests: one tool, `submit_contact_support_request`.

Records are the largest group and reports the second largest. The listing presents the tools as a single alphabetical list of names, so this grouping is inferred from the names.